**Q: A colleague told me Anthropic has a Cowork plugin that helps advisors spot portfolio drift and tax exposure. Did she get that right?**

She did. Anthropic's wealth management plugin helps advisors analyze portfolios, identify drift and tax exposure, and generate rebalancing recommendations at scale. It is one of five finance plugins that Anthropic built for Cowork and introduced in its "Cowork and plugins for finance" announcement; the others are financial analysis, investment banking, equity research and private equity. The wealth management plugin is in Anthropic's public finance plugin repository, and it can be installed directly or customized for a firm's workflows, terminology and needs.